The digest printed inside Helm's `chart reference digest mismatch` error is not safe to copy into your command for a Claude Enterprise MCP tunnel, since the registry's digest can belong to a replaced chart. Compare your command's chart version and digest with your records or the MCP tunnel releases page. When both are correct, contact your Anthropic account team. If a change is urgent in the meantime, remove `:<chart-version>` from the chart address and keep the digest that you verified.